**If I drop files into references/ and examples/, is it enough that they're there, or does SKILL.md have to mention them?**

SKILL.md has to mention them. The skill-development skill in Anthropic's plugin-dev toolkit for Claude Code warns that when SKILL.md says nothing about references/ or examples/, Claude doesn't know those resources exist. Its fix is an "Additional Resources" section in SKILL.md that lists each file by path with a short description:

```markdown
## Additional Resources

### Reference Files
- **`references/patterns.md`** - Detailed patterns
- **`references/advanced.md`** - Advanced techniques

### Examples
- **`examples/script.sh`** - Working example
```

With that section in place, Claude knows where to find the additional information.